Priya builds a small tutoring website with video calls. She wants her code to react when things happen in a call, and to stop reacting once a student leaves the lesson page.

The Zoom Video SDK for Web handles this with events. Its events reference, part of the Video SDK skill in the partner-built Zoom plugin in Anthropic's knowledge-work-plugins GitHub repository, shows two calls. `client.on` takes an event name and a handler function that receives the payload. `client.off` takes the same event name and the handler to remove.

```javascript
// Register
client.on('event-name', (payload) => { /* handle */ });

// Unregister
client.off('event-name', handler);
```

Because `client.off` asks for the handler, Priya keeps her function in a variable named `handler`, passes it to `client.on` when the lesson opens, and passes it to `client.off` when it closes.